A data scientist who usually writes loose notebook code is adding a new tool to the Computer-Use Demo in anthropics/claude-quickstarts, the project that lets Claude control a desktop computer. She wants her Python to match what is already there, from naming to how failures are reported.

The code style part of the repository's CLAUDE.md guide sets out what to follow. Functions and variables take snake_case names, while classes take PascalCase. Imports are ordered with isort, using its combine-as-imports setting. When her tool fails, the error is handled with the project's custom `ToolError`. Every parameter and every return value needs a type annotation, which her notebook habits would have skipped. For structuring classes, the guide calls for dataclasses and abstract base classes.